The developer of a bus-timetable assistant is about to write a wrapper that resends any Claude call failing with a rate-limit or server error. First she wants to know which failures already get a second try.

The Anthropic TypeScript SDK resends these automatically, up to two times by default:

- connection errors
- timeouts
- 408 Request Timeout
- 409 Conflict
- 429 Too Many Requests
- 5xx server errors

The status code is not always the deciding factor. If a response includes an `x-should-retry` header, whose value is `true` or `false`, the SDK obeys the header in place of the status. A 5xx response marked `x-should-retry: false` is not resent, and a status missing from the list is resent when the header says `true`.

Since rate limits and server errors are covered, she drops the wrapper and uses the `maxRetries` option to change the number of retries.